A team that wants its whole Claude API spend reviewed, from how requests are shaped and cached through loop structure, output and batching to effort and model, needs one pass over all of these. The pass should open by fixing scope, a quality bar and a baseline, and hand back a cost profile together with the changes. The `cost-optimize` subcommand provides this workflow, invoked as follows:

```
/claude-api cost-optimize
```